**The Anthropic Python SDK: from a whole reply to streamed text**

Python applications reach the Claude API through the Anthropic Python SDK, which works synchronously or asynchronously and can stream. Its integrations extend to Microsoft Foundry, Amazon Bedrock, Claude Platform on AWS, and Claude Models on Google Cloud in both its Google managed and Anthropic managed forms.

The simplest use waits for a complete reply. The returned message keeps its output in content blocks, and a program prints those whose type is text:

```python
from anthropic import Anthropic

client = Anthropic()
message = client.messages.create(
    max_tokens=1024,
    messages=[{"role": "user", "content": "Hello, Claude"}],
    model="claude-opus-5-6",
)
for block in message.content:
    if block.type == "text":
        print(block.text)
```

To show text while it arrives and still end up with a message object, use the streaming helper `client.messages.stream(...)`. It is entered as a context manager, accumulates the response, and supplies SDK-specific events. The async form looks like this:

```python
import asyncio
from anthropic import AsyncAnthropic

client = AsyncAnthropic()


async def main() -> None:
    async with client.messages.stream(
        max_tokens=1024,
        messages=[{"role": "user", "content": "Hello, Claude"}],
        model="claude-opus-5-6",
    ) as stream:
        async for text in stream.text_stream:
            print(text, end="", flush=True)
        message = await stream.get_final_message()
        print(message.to_json())


asyncio.run(main())
```

Readers with a project still on a 0.x release should expect breaking changes when moving to v1. Those changes are enumerated in the v1 migration guide, kept on GitHub in the `anthropics/anthropic-sdk-python` repository.